**Asking for a pollable job on a `2025-11-25` connection**

A lab technician's desktop client connects to a genome-alignment server over the Model Context Protocol (MCP). The connection negotiates version `2025-11-25`, and the client's developer, Wen, wants slow alignments to come back as something he can check on later.

On that version, the feature that fits is legacy experimental tasks, declared with the `tasks.*` capability. As SEP-2663 (created 2026-04-27, Final) summarizes it, the client opts in for each request by setting the `task` parameter on `CallToolRequest`. The server then uses these methods as the `2025-11-25` specification defines them:

- `tasks/result`
- `tasks/get`
- `tasks/cancel`
- `tasks/list`, where supported

The newer Tasks extension, `io.modelcontextprotocol/tasks`, does not apply to this pairing of version and capability. Because `tasks/list` is available only where a server supports it, Wen should not assume that every server offers it.